**One tool definition or two?**

*I want an order lookup that Claude's code execution can call, and I also want sample arguments on it. A colleague says to register it twice, once per feature. Go SDK.*

A single `anthropic.ToolParam` carries both. `AllowedCallers` sets up programmatic tool calling and `InputExamples` supplies the sample inputs:

```go
Tools: []anthropic.ToolUnionParam{
    {OfCodeExecutionTool20260120: &anthropic.CodeExecutionTool20260120Param{}},
    {OfTool: &anthropic.ToolParam{
        Name:           "lookup_order",
        Description:    anthropic.String("Look up an order by id. Returns it as JSON."),
        InputSchema:    anthropic.ToolInputSchemaParam{Properties: map[string]any{"order_id": map[string]any{"type": "string"}}, Required: []string{"order_id"}},
        AllowedCallers: []string{"code_execution_20260120"},
        InputExamples:  []map[string]any{{"order_id": "A-1001"}},
    }},
},
```

The slice has two entries, but the first is the code execution tool that must accompany `AllowedCallers`, not a duplicate of `lookup_order`. Neither field needs a beta namespace or header on the Claude API.